**`feedbackSurveyRate`**

`feedbackSurveyRate` is a Claude Code setting that changes how often the session quality survey appears. It is one of the privacy and telemetry settings. The scope is `Any file`, so the key is valid in `~/.claude/settings.json`, `.claude/settings.json`, `.claude/settings.local.json`, and the managed settings that an organization deploys.